**A recurring pattern in what gets handed to AI**

Choices about assigning creative work to AI tend to cluster into a small number of recognizable groups. Claude Academy's AI Fluency for Creative Work course supplies vocabulary for them in the lesson after Delegation and Diligence, where learners also consider where their current practice falls. The course counts these clusters as five roles around which Delegation decisions gather.